**I learned that a Claude Managed Agents session waiting on my client can never take a user message until I resolve the pending tool work. Does that still hold with async tools?**

"Never" is too strong. The base rule is that a session waiting on you (`stop_reason: requires_action`) accepts only settle events, meaning events that resolve in-progress work: `user.tool_confirmation`, `user.tool_result`, `user.custom_tool_result` and `user.interrupt`.

Async tools loosen that rule. When they are in use, a session waiting on you usually accepts a `user.message` in addition to the settle events. Note the word "usually": acceptance is not guaranteed. The exception also concerns sessions waiting on the client, which is a separate case from a session paused at its budget with `budget_reached`.